# Reviewing Helm values before upgrading self-hosted Claude Managed Agents to 0.20.0

An operator on release 0.18.0 of self-hosted Claude Managed Agents, deployed on Kubernetes, copied the server values file `cma-server-values.yaml` and the sandbox values file `cma-values.yaml` into the top directory of the new archive. The server copy contained this excerpt:

```yaml
release: 0.20.0
image:
  tag: 0.18.0
```

The sandbox copy was unchanged from the old install.

**Comment 1: the sandbox copy has no release line.** `release: 0.20.0` belongs at the top level of every copied file, the server file and each sandbox file alike. `helm upgrade` fails when it's missing.

**Comment 2: the tag still names the old build.** A file that sets `image.tag`, `image.reference` or `image.references` has to point to the new images. This mistake is easy to miss, because Helm can report success while the old images go on running. The corrected excerpt is:

```yaml
release: 0.20.0
image:
  tag: 0.20.0
```

**Comment 3: check where each new key goes.** Server settings sit under `server.config` in the server values file. Changes that the upgrade procedure marks as Kubernetes items name chart values, and those go outside `server.config`.

**Comment 4: leave the running release's files alone.** The release-specific changes come in lists labelled by starting release, such as "From 0.18.0". Work from the newest list back and stop after the one for the installed release. Unless an item says otherwise, make each change ahead of the maintenance window and only in the new copies, because the old release refuses to start with a setting it doesn't support.